When you want Anthropic to verify an issuer's tokens without fetching keys over the network, place the keys in the registration request itself. The Claude API takes them as an array of JSON Web Key (JWK) objects named `keys`, and an empty array is not allowed because the minimum is one item. This is the `BetaJWKSInline` shape: a `jwks` object with `type: "inline"`, sent to the beta endpoint `POST /v1/organizations/federation_issuers`. Below, `$JWK` contains a single key object.

```bash
JWKS="{\"type\": \"inline\", \"keys\": [$JWK]}"
```